Ingrid maintains a Linux laptop and a container image for her lab, and she wants to talk to Claude Code in both. The laptop reports `Voice mode needs SoX to record`. The container, which already has SoX, reports `Voice mode needs a microphone, and SoX couldn't open one`.

SoX is an audio tool that Claude Code voice dictation can use for recording on Linux. The first message is solved by installing it with the command printed in the error, for example:

```
sudo apt-get install sox
```

The second message isn't about a missing SoX install. It means SoX is present but the host has no audio capture device, which happens on a headless server or in a container. To dictate, Ingrid has to run Claude Code on a machine that has a microphone, such as her laptop.